A startup founder, Ngozi, wants to reveal her plugin's code on launch day, three weeks away. She would also like the listing review under way by then, and she assumes she must choose between opening the code early and starting review late.

Anthropic's directory lets her have both. In the developer portal at claude.ai/directory/manage, a plugin can be validated and submitted while its GitHub repository is private, and the directory scans it while it's private. Review can start before the code is published.

For the portal to read the private repository, her connected GitHub account must be able to push to it, she must agree to the source upload, and the Claude GitHub App must be installed on it and connected to her Claude organization. Publishing and relisting still need a public repository, so the listing can't go live until she makes it public.